`client.organization.invites` is the Anthropic Python SDK resource for organization invites. `create(**params)` calls POST /v1/organizations/invites and `retrieve(invite_id)` calls GET /v1/organizations/invites/{invite_id}; both return an `OrganizationInvite`. `list(**params)` calls GET /v1/organizations/invites and returns `SyncPage[OrganizationInvite]`. `delete(invite_id)` calls DELETE /v1/organizations/invites/{invite_id} and returns `InviteDeleteResponse`. The SDK's method reference shows no update method for invites. Below, `client` is the SDK client and `params` holds request parameters.

```python
invite = client.organization.invites.create(**params)
invite = client.organization.invites.retrieve(invite_id)
page = client.organization.invites.list(**params)
gone = client.organization.invites.delete(invite_id)
```